**How a paused agent can be unpaused by sandbox code**

Pausing an agent on a self-hosted Claude Managed Agents server can be reversed by any code that holds the server API key, since that key allows unpausing agents. Other secrets can be within a sandbox's reach too, such as the environment key used by a worker that polls for work. Once the sandbox is stopped and its work item is force-stopped, go through every credential that the sandbox could read, revoke it, and replace it.